**Q: Hi all! I like labeling things, so when my slow export tool finally finishes I send one user message with a little "Export update:" note followed by the result. The Claude Messages API rejects it with a 400 saying `` `tool_result` blocks must come before other content ``. Do I have to lose the note?**

A: You can keep it. Your export call was first answered with `status: "running"`, which makes it an async call, and the result that you send later is a late result. When other content shares a `user` message with a late result, move that message's `tool_result` blocks ahead of it. The message's `content` then looks like this:

```json
[
  {"type": "tool_result", "tool_use_id": "<id of the export call>", "status": "completed", "content": "Export finished."},
  {"type": "text", "text": "That was the export update."}
]
```

If the message holds several `tool_result` blocks, move all of them ahead of the note.